When a Claude API attempt is truncated by its output cap, the right handling is to count it as a failure and to avoid retrying under an identical cap. The model is never shown the cap, so it cannot shape a retry to fit inside it. The signal that identifies this case is the response's stop reason:

```json
{"stop_reason": "max_tokens"}
```